Capturing meetings, transcribing them automatically, and then letting a user search and retrieve all of that material from inside Claude is the job described in the Claude marketplace listing for TwinMind. The listing calls the app an AI meeting memory and carries the tagline "AI notes & Memory."